Claude in Chrome is how Claude Cowork, the Claude desktop app mode for delegating tasks, works in the browser. It comes into play for web tools that don't have a connector, meaning a link between the app and Claude. Claude in Chrome reads and acts on the page itself, which covers dashboards, portals or anything behind a login.